**I'm building a literature-search app on the Claude API. Is PubMed limited to the chat interface, or can my backend call it?**

Your backend can call it. Developers reach the PubMed MCP server programmatically through Claude's Messages API by using the MCP connector, the feature that lets a Messages API request connect to a remote MCP server. The PubMed server's URL is `https://pubmed.mcp.claude.com/mcp`.

There are two requirements. You need an Anthropic API key, and requests must carry this beta header:

```
anthropic-beta: mcp-client-2025-11-20
```

With those in place, your application can use PubMed search through Claude.